HIPAA eligibility for PDF support on Claude Platform depends on how the PDF reaches Claude. It applies to PDFs sent inline through the Messages API. It does not extend to PDFs sent through the Files API, the route in which a file is uploaded first and then referenced by its `file_id`.